The code_verifier in PKCE (Proof Key for Code Exchange) is a random string that should be 43 to 128 characters long, according to the PKCE guide in the Zoom plugin, a partner-built plugin in Anthropic's knowledge-work-plugins repository. The code_challenge derived from it should be 43 characters long when it is made with the S256 method, which is the SHA256 hash of the verifier. The guide checks both lengths by logging them in JavaScript.

```javascript
const { code_verifier, code_challenge } = generatePKCE();

console.log('Verifier length:', code_verifier.length); // Should be 43-128
console.log('Challenge length:', code_challenge.length); // Should be 43 for S256
```